Three of four marketed anti-PD-L1 antibodies tested had their binding domains missed by a three-program screen, which also failed to distinguish a micromolar partner from a picomolar one. The same PD-L1 screen did hold all thirteen public negatives under 0.25, and it picked up both natural and engineered PD-1. Owing to their construction, designed helical miniproteins are expected to outscore real binders on it. Anthropic's Binder Gauntlet guide reports these results from the skill's `backtests.md` to set users' expectations.